**Structured outputs and zero data retention**

*When Claude returns JSON that matches my schema, what gets stored? Does the feature count as zero data retention?*

Structured outputs, which make Claude's response follow a JSON schema you send with the request, have qualified eligibility for zero data retention (ZDR). Neither your prompts nor Claude's outputs are stored. A single item is cached, the JSON schema, and it is kept for up to 24 hours since its last use. That period is measured from the most recent use of the schema. In an invoice extraction request, for example, the invoice text and the extracted values are not stored, while the schema describing the invoice fields is cached. Restrictions also apply to Covered Models, so account for those when choosing a model.